**Two toolsets, one member name**

A `tool_use` block named `screenshot` is ambiguous when a request offers Claude both desktop control and webpage control, and so is one named `key`. This arises because the computer use tool and the browser use tool, which is meant for work inside webpages, may be declared together. Routing a call correctly matters, since the toolsets operate independently and each uses a separate coordinate frame. The field that identifies the owner of each call is `toolset_name`.